Claude's OpenAI SDK compatibility endpoint rejects the `"adaptive"` thinking type, answering such a request with a 400 error. Adaptive thinking is the mode where Claude determines whether and how much to think, and on the Claude Messages API it is requested with this field:

```json
"thinking": {"type": "adaptive"}
```

The value is valid on `messages/create` for models that support adaptive thinking, but a request through OpenAI SDK compatibility needs a different thinking value, one that the endpoint accepts.